An organization that wants to know how AI agents address core enterprise use cases, and where to begin with them, can find both topics in one on-demand webinar on claude.com. That session deals with transforming work at scale through agents powered by Claude. Its speakers come from Asana and from Anthropic, and its title is "How Anthropic and Asana transform work at scale with AI agents."